# Assembling a customer support prompt from parts (Claude API, Python)

Anthropic's Acme Insurance example is a car insurance support chatbot written in Python on the Claude API, with Claude Opus 5.6 (`claude-opus-5-6`) as its model. Its prompt is built from small pieces in a file called `config.py`. Each product has its own string constant, such as `STATIC_CAR_INSURANCE` and `STATIC_ELECTRIC_CAR_INSURANCE`. Writing one part at a time makes debugging easier, because a single part can be adjusted quickly.

Static context is the fixed company and product information that Claude draws on when answering. Every such block is enclosed in `<static_context>` XML tags, which sit inside the string itself. This is the car insurance block, shortened:

```python
STATIC_CAR_INSURANCE = """
<static_context>
Car Insurance Coverage:
Acme's car insurance policies typically cover:
1. Liability coverage: Pays for bodily injury and property damage you cause to others.
2. Collision coverage: Pays for damage to your car in an accident.
</static_context>
"""
```

Once all the pieces exist, they are joined with spaces into one string. Static context comes first, then the sample conversations (`EXAMPLES`), then the dos and don'ts (`ADDITIONAL_GUARDRAILS`):

```python
TASK_SPECIFIC_INSTRUCTIONS = " ".join(
    [
        STATIC_GREETINGS_AND_GENERAL,
        STATIC_CAR_INSURANCE,
        STATIC_ELECTRIC_CAR_INSURANCE,
        EXAMPLES,
        ADDITIONAL_GUARDRAILS,
    ]
)
```

One constant is deliberately absent from the list: `IDENTITY`, the role prompt that casts Claude as Eva, a friendly and knowledgeable AI assistant for Acme Insurance Company. It is written separately as the system prompt. The split follows Anthropic's prompting advice, applied here to Claude Opus 5.6: Claude works best when most prompt content is inside the first `User` turn, and role prompting is the only exception.